The ai-entity-fact-reconciliation skill comes with SEO Toolkit & AI Visibility - Automations.app, a plugin in the Claude marketplace. According to the plugin's listing, it reconciles verified business facts across owned pages used by AI systems. Five inputs are named for the skill: the approved business identity, URLs, policies, product facts and page snapshots.